A sales operations agent connects to a CRM through an MCP server and has a tool governed by a permission policy. Before letting it fan work out, the developer asks whether the workers it invents need separate credentials, or could slip past that policy.

Claude Managed Agents (beta) calls these workers inline agents: agents defined by the workflow, the program the session agent writes to run many agents. An inline agent's tools, MCP servers, and skills are a subset of the session agent's. It gets all of them, but the API doesn't guarantee that, so the product shouldn't depend on the full set.

Tools keep their permission policies when an inline agent uses them. For MCP servers, the inline agent uses the credentials that the session resolves for them.